An editor is handed a draft concept statement for a generative artwork. It explains noise three times, never mentions care in execution, and dictates every coding decision. The algorithmic-art skill in Anthropic's anthropics/skills GitHub repository has three critical guidelines for the algorithmic philosophy, the .md document Claude writes before the p5.js code, and the draft breaks all of them.

"Avoid redundancy" means mentioning each algorithmic aspect once, and not repeating concepts about noise theory, particle dynamics or mathematical principles unless adding new depth. "Emphasize craftsmanship REPEATEDLY" means stressing several times that the final algorithm should appear refined with care. "Leave creative space" means being specific about the algorithmic direction while staying concise enough that the next Claude has room to make interpretive implementation choices at an extremely high level of craftsmanship.